Suppose Claude, working in Claude Code, issues a command that mistakenly targets files in the wrong folder for deletion, or one that fetches a script from a site you don't recognize. You'd rather see the command fail than have it alter files beyond your starting folder or reach a website you never allowed. Turning on Bash sandboxing makes that outcome possible by placing operating system limits on Claude's shell commands. Those limits hold for sandboxed commands both when you approve them by hand and when you use auto mode, in which Claude Code can approve commands for you.